# Architecture interview question: a weekly agent that opens a pull request

**Question.** A Claude agent should update a repository every Monday, open a PR, and post a link to it in a chat channel. The team runs both cloud and self-hosted environments. How would you set this up in Claude Managed Agents with the Python SDK?

**Strong answer.** Use a scheduled deployment (beta), which starts a session whenever its cron schedule fires, and settle two choices.

*Environment.* A `github_repository` resource on a deployment requires a cloud environment, as does a `file` resource, so a job with the repository attached goes to the cloud. A self-hosted environment can attach `memory_store` resources when it uses an SDK worker. Those have to be added through the API or SDK, since the Console deployment form doesn't offer them for self-hosted environments.

*Starting event.* The PR is one deliverable per run, so the default is `user.define_outcome` plus a starter rubric, matching the default for sessions. The chat post comes after the artifact exists, and the run keeps its outcome.

The call is `client.beta.deployments.create(...)`. The repository resource is omitted here, and `outcome_event` stands for the prepared `user.define_outcome` event:

```python
deployment = client.beta.deployments.create(
    name="Monday repository update",
    agent=agent.id,
    environment_id=environment.id,
    async_tools={"type": "enabled"},
    initial_events=[outcome_event],
    schedule={
        "type": "cron",
        "expression": "0 9 * * 1",
        "timezone": "America/New_York",
    },
)
```

**Follow-up.** Asked what a plain text start would look like for a job with no checkable output, the candidate replaces `outcome_event` with `{"type": "user.message", "content": [{"type": "text", "text": "Escalate stalled tickets."}]}`.